A company acting as data processor can expect a customer's Data Processing Agreement to try to shift operational burden its way. Countering that means checking each clause against the company's own playbook, answering any out-of-playbook demand with the standard position recorded in the config CLAUDE.md, and keeping the acceptable position in reserve as a fallback. Anthropic's claude-for-legal repository sets out these steps for Claude as the processor-side "defensive review" of the `dpa-review` skill, which belongs to the privacy-legal plugin.